To have Claude call Google Cloud APIs under an identity that your IAM policies control, let Google Cloud exchange Claude's identity token for an access token. A workload identity pool is what accepts the token. Naming a service account is optional; when one is named, the federated identity acts as it. Among the four options in Claude Tag's Federated agent access, this one is the Google Cloud identity connection type.